**Division of work: engineer and Owner on a Claude Enterprise MCP tunnel**

Two people finish a Docker Compose install of an MCP tunnel. The engineer runs the tunnel stack on a Linux host. The Owner, meaning an Owner or Primary Owner of the organization, acts in claude.ai.

| Task | Engineer | Owner |
| --- | --- | --- |
| Retire the setup token | Reports that setup passed | Revokes it under **Setup tokens** on the tunnel's page |
| Check the trusted CAs | Prints the CA fingerprint of every install | Compares them with **Certificates** on the tunnel's page |
| Add a connector | Sends the URL, the authentication settings to choose and any OAuth client ID | Creates the custom connector |

The first two rows apply whenever a setup token was created for the tunnel, once per token. The comparison is needed because a certificate authority (CA) that a token added stays on the tunnel after the token is revoked.

For the third row, the engineer builds one URL per MCP server from the route name, the tunnel domain shown on the tunnel's page and the server's path, such as `https://docs.abc123.tunnel.anthropic.com/mcp`. On another install of an existing tunnel, servers that have a connector are skipped.

The Owner opens **Organization settings > Connectors**, clicks **Add** or **Add connector**, picks the custom connector option and selects **Web** if asked for a type. After filling in the URL, name and authentication settings, the Owner keeps **Tunnel OAuth configuration** off and clicks **Add**. Other steps can replace these when the OAuth authorization server is inside your network or its source-IP allowlist blocks Anthropic, so the engineer checks that before the handoff.